Code that creates environments through the beta Claude API handles a single response shape, whether the environment is Anthropic Cloud or self-hosted. The response to `POST /v1/environments` gives an identifier such as `env_011CZkZ9X2dpNyB7HsEFoRfW` in `id`, the fixed value `"environment"` in `type`, and the `name`, `metadata` and `config`. The `description` comes back null if none was set, and `scope` is optional. This shared resource is called `BetaEnvironment`. Some fields of a self-hosted one:

```json
{
  "id": "env_011CZkZ9X2dpNyB7HsEFoRfW",
  "type": "environment",
  "description": null,
  "config": {"type": "self_hosted"}
}
```